# Which file to open: a decision guide for the commerce-agents shopping core

Developers working on the shopping agent in Anthropic's anthropics/commerce-agents repository can use this guide to pick the right module of the `shopping_agent` package, found in `shopping-agent/core`.

**The question is about a setting.** Open `config.py`. Its `ShoppingAgentConfig` is where capabilities and domain rules, the `enable_*` system switches, cart caps and grounding lexicons are held.

**The question is about a control on the cart.** Open `gates.py`. Cart provenance, quantity caps and the per-session write lock are there, along with the options hold, which means that a product family enters the cart as one of its variants. Caps come up in two files, as cart caps in `config.py` and quantity caps in `gates.py`.

**The question is about grounding.** The lexicons belong to the configuration, while `grounding.py` has the policy, order and catalog grounding rules, which are for the earlier models.

**The question is about the fence or the extraction prompt.** Look in `fencing.py` and `memory.py`, which between them hold the `storefront_data` fence and the extraction prompt.

**The question is about a data shape.** Open `types.py` for products, cart, orders, policies and disclosures, and for `ShoppingSessionContext` and `ShoppingSessionState`. A family record there has `options` and `variants`, with `option_values` and `variant_of` on the variants.

**The question is about built-in components or streaming.** Open `enrichment.py`, where the built-in components are joined to session records and partial payloads are handled while streaming.